**Q: Does Pass@10 mean the correct result has to be ranked first in ten tries?**

No. Pass@k is a retrieval metric, and it doesn't require first place or repeated attempts. Each evaluation query has a "golden" chunk or document, which is the item that retrieval is expected to find. Pass@k checks whether that golden item is present anywhere in the first k documents retrieved for the query.

For Pass@10, k is 10, so a query passes when its golden chunk is among the first ten results, whether it sits at position one or position ten. The Claude Cookbook guide "Enhancing RAG with contextual retrieval" uses Pass@k to evaluate the retrieval side of its Retrieval Augmented Generation (RAG) system.